# How to Write the Two Prompts for an Evaluator-Optimizer Loop

The Claude Cookbook evaluator-optimizer recipe (Python, December 2024) runs a generator call that writes a solution and an evaluator call that reviews it. Each call has its own prompt. These steps follow the recipe's coding example.

## The evaluator prompt

**Step 1: List the criteria.** The example opens with a numbered list.

```
Evaluate this following code implementation for:
1. code correctness
2. time complexity
3. style and best practices
```

**Step 2: Limit the role.** Tell the model that it is evaluating only and should not try to solve the task.

**Step 3: Define a pass.** The example sets a strict bar.

```
Only output "PASS" if all criteria are met and you have no further suggestions for improvements.
```

**Step 4: Fix the output format.** One tag holds a verdict chosen from three values, and a second tag explains what should change and why.

```
<evaluation>PASS, NEEDS_IMPROVEMENT, or FAIL</evaluation>
<feedback>
What needs improvement and why.
</feedback>
```

## The generator prompt

**Step 5: State the goal.** The example tells the model to complete the task given in `<user input>`. The task string wraps its text in that tag.

**Step 6: Ask for reflection.** When feedback from previous generations is present, the model is told to reflect on it to improve the solution.

**Step 7: Separate the plan from the answer.** A `<thoughts>` tag carries the model's understanding and improvement plan, and a `<response>` tag carries the code.

```
<thoughts>
[Your understanding of the task and feedback and how you plan to improve]
</thoughts>

<response>
[Your code implementation here]
</response>
```

Both prompts ask for concise output. Keep the four tag names as shown, because the recipe's Python functions extract content by the names `thoughts`, `response`, `evaluation` and `feedback`.